Grace is the office manager at a veterinary clinic. Her login to the bookkeeping system shows some records and hides others, and she wonders whether asking Claude for a weekly summary will bring up the hidden ones.

It won't. With the Claude for Small Business plugin, existing permissions in each connected tool hold. Claude reads what Grace's account in that tool can read, and it can't see data she doesn't already have access to. This applies tool by tool, whether the connection is to accounting, payments, a CRM or email. When she runs a skill such as /monday-brief or /close-month, Claude works from the records that her own accounts can open. If a figure is missing from the result, whether her account can see it in that tool is worth checking.